An online furniture shop generates product blurbs with an old Go service that still calls Claude through the legacy Text Completions API. The maintainer is upgrading the SDK to the major version that uses Claude API version `2026-10-21` and can no longer find that API in it.

Text Completions is removed from the TypeScript, Go, Java, and Ruby SDKs and from the `ant` CLI. Newer models and features don't support it. The replacement is the Messages API, which takes a list of messages with roles. A raw request shows the shape that the service has to move to:

```bash
curl https://api.anthropic.com/v1/messages \
  -H "x-api-key: $ANTHROPIC_API_KEY" \
  -H "anthropic-version: 2026-10-21" \
  -H "content-type: application/json" \
  -d '{
    "model": "claude-opus-5-6",
    "max_tokens": 1024,
    "messages": [{"role": "user", "content": "Hello, Claude"}]
  }'
```